Being able to launch a background run of many agents is one thing, and knowing when to launch it is another. Claude Managed Agents covers each with a separate piece of setup on the agent. Guidance on timing comes from a system-prompt line stating when a run should begin. The ability comes from `workflows: {type: "enabled"}` placed in `multiagent`. Together, the line and the setting make up the setup for dynamic workflows.